If a deterministic tool such as a linter can check code style, that tool should do the job rather than an AI reviewer loop. Iteration also wastes tokens when the first attempt is already good enough. It does not suit real-time applications that need immediate responses, simple routine tasks like basic classification, criteria too subjective for an AI evaluator to apply consistently, or cases where resource constraints outweigh the quality gains. These are the situations in which Anthropic's March 5, 2026 workflow patterns article advises against the evaluator-optimizer workflow, its generate-and-critique pattern.